`strict: true` on tools is the Claude API setting for strict tool use, which relies on the same grammar pipeline as structured outputs, the feature that makes Claude's response follow a JSON schema. Because the pipeline is shared, the qualified Zero Data Retention (ZDR) terms of structured outputs extend to it. Prompts and Claude's outputs are not stored, only the JSON schema is cached (for up to 24 hours since last use), and restrictions apply to Covered Models.